**Q: Say we try the new projects beta for a while and then switch it off. What happens to what people already built?**

When Projects is off for a Claude Team or Enterprise organization, existing projects on the new version become read-only. Some early access users are an exception to the read-only rule. The other effect concerns automation: scheduled tasks in those projects stop. If anyone depends on a scheduled task inside a new-version project, warn them before the change, because that task won't keep running while Projects is off. The new version is in public beta on both plans, and the organization setting that enables it is called Project coordinator.